During code review of a job listings aggregator, a teammate flags a pull request: "You want Claude to trim career pages with code, but you listed no tool for running code. Won't that fail?"

The pull request is correct. It uses Claude's web fetch tool with dynamic filtering, in which Claude writes and runs code to filter fetched pages before they enter context. That code runs on the code execution tool, and the API enables code execution automatically for the request. Nothing extra goes in the `tools` array. The Python SDK call stays this short:

```python
response = client.messages.create(
    model="claude-opus-5-6",
    max_tokens=4096,
    messages=[{"role": "user", "content": "List the backend roles at https://example.com/careers"}],
    tools=[{"type": "web_fetch_20260318", "name": "web_fetch"}],
)
```

What matters is the version, `web_fetch_20260209` or later, and the model, Claude 4.6 and later or Claude Mythos Preview. Azure-hosted Microsoft Foundry deployments offer only the basic version.